Nobody reads the output of Ingrid's invoice-audit agent until morning, so she would like to queue the work overnight. Her agent looks up a record, reads the result, and then chooses the next lookup.

The Batch API on the Claude API defers non-interactive workloads to an async queue, but it requires independent, single-shot requests. A synchronous loop, in which each turn depends on the last tool result, cannot be submitted as it stands. Ingrid has to change the shape of the task: fetch in advance every record the loop could ask for and send one complete request per invoice.

The Claude Cookbook's cost-optimization guide (August 9, 2026) did this with a Sonnet claims agent at medium effort. Ten claims became 10 requests instead of about 33. Both batch trials scored 9/10 against 10/10 interactively, so she should rerun her eval after the rewrite.